**Briefing: deleting chats, files, projects and documents with the Compliance API**

Anthropic's Compliance API includes DELETE endpoints for chats, chat files, projects and project documents.

```
DELETE /v1/compliance/apps/chats/{claude_chat_id}
DELETE /v1/compliance/apps/chats/files/{claude_file_id}
DELETE /v1/compliance/apps/projects/{project_id}
DELETE /v1/compliance/apps/projects/documents/{document_id}
```

**Chats.** Deleting a chat is permanent and reaches beyond the chat itself: all associated messages and files are deleted with it. The operation is destructive and cannot be undone. The read counterpart is `GET /v1/compliance/apps/chats/{claude_chat_id}/messages`, which retrieves the chat's message history and file metadata.

**Chat files.** The file endpoint is narrower, permanently deleting one specific file. It carries the same warning, since it too is destructive and cannot be undone. A GET request to the same path retrieves the metadata of a file referenced in chat messages without downloading it, and adding `/content` downloads the bytes.

**Projects.** The project endpoint deletes a project for compliance purposes. A GET request to the same path returns detailed information for that project.

**Project documents.** The document endpoint deletes a project document for compliance purposes. A GET request to the same path fetches the document's content and details, and `GET /v1/compliance/apps/projects/documents/{document_id}/metadata` returns metadata without the content body.

For files, projects and documents, the GET and DELETE requests use an identical path, so the HTTP method alone decides whether the resource is read or removed.